**Does a board-game publisher need a second upload routine?**

A publisher's rules-checking tool already uploads rulebook documents to the hosted service so that an agent can look for contradictions. The team is moving to a self-hosted Claude Managed Agents server and has set aside a week to write a new uploader.

That work isn't needed. Clients upload through the Files API on a self-hosted server just as they do on the hosted service. The single addition is the `self-hosted-files-2026-12-09` beta, and an upload sent without it gets a `400` error. Once uploaded, a rulebook can be shown to the agent in any message by its ID.

Two conditions apply. The self-hosted Files API is in preview and stays off until the server has a file store, meaning a bucket or, for servers on one host, a directory. Any code path that still targets the hosted service must omit the beta, since that service refuses it.